One element chart can serve a civil case at the pleadings stage, in discovery, at a motion for summary judgment and at trial, provided the output is framed for the stage the case has reached. That is why Claude is instructed to ask the user for the phase rather than build a different chart for each one. The instruction, summed up as "Same chart; different framing on the output," is Step 5 of the civil workflow in `/claim-chart`, a skill in the Litigation Counsel plugin of Anthropic's claude-for-legal repository.